Halfway through drafting a report, an agent turns out to be covering the wrong quarter. The application has no need to let the run complete first. It can interrupt the agent to change direction, or it can send another user event, a message from application to agent, that guides the work in progress. Claude Managed Agents (beta) supports both, as interrupting and steering.